**Workflow of the client-review skill**

`client-review`, the client meeting preparation skill in the meeting-prep-agent plugin of Anthropic's anthropics/financial-services repository, is organized as a workflow of six steps:

1. Client Context
2. Portfolio Performance
3. Allocation Review
4. Talking Points
5. Proactive Recommendations
6. Output

The sequence opens with gathering information about the client and closes with the materials for the meeting.